**Q: I want a monthly skill usage total for our Claude Enterprise org. Do I really have to call the analytics endpoint once per day and stitch the results together?**

No. Send `starting_date` to the Claude API's Get Skill Usage endpoint. It turns on rollup mode, which returns one row per entity aggregated over the whole date range instead of a single day's figures:

```http
GET /v1/organizations/analytics/skills?starting_date=2026-03-01&ending_date=2026-04-01
```

`starting_date` is a UTC date in YYYY-MM-DD format, it is inclusive, and it can't be earlier than 2026-01-01. The request above covers all of March because `ending_date` is exclusive. Leave out `date`, the single-day parameter, because it can't be combined with `starting_date`. Your API key needs the `read:analytics` scope.